Is automatic conversation summarization on the Claude API compatible with zero data retention (ZDR)? It is eligible, although Covered Models are subject to restrictions. The results of the server-side summarizing are handed back and round-tripped statelessly through the API response. The feature in question is threshold compaction, a beta that triggers when input tokens reach a configured threshold.